A returned object whose fields are arranged differently from the schema is not necessarily a fault in Claude structured outputs. Two cases allow it. If the object is the input to a strict tool, one defined with `strict: true`, its properties may be listed in any sequence. If the object is a JSON output, an optional property (one that is not in `required`) may turn up in any position with most schemas. Looking values up by key handles both. Claude 5.5 and earlier models differ on some rules.